A compensation analyst has a spreadsheet of minimum salary figures she compiled a while ago. She wonders whether it is enough to confirm that a new analyst role can be treated as exempt.

The hiring-review skill in Anthropic's claude-for-legal repository (employment-legal plugin) sets a rule for Claude here: "Research before calling exemption." Claude is told to identify the currently operative salary thresholds, both federal and state, along with the duties test or tests that apply to the role. A duties test asks whether the job actually involves the exempt duties.

The skill notes that several states index their thresholds annually, and several have thresholds tiered by employer size. It instructs Claude to cite primary sources and verify currency, so a review run with `/hiring-review` is meant to rest on the figures in force at the time of that review.